Getting a blocked request through to the Claude API may come down to permitting it on your own side. If you see an API connection error and a rule or restriction is preventing access to the Claude API endpoint, the change belongs in your firewall or network settings, which should be set to let that connection pass. Errors of this kind usually originate on the user's end.